The roadmap-update skill of Anthropic's Product Management plugin poses four questions for reducing roadmap dependencies. The first asks whether a simpler version can be built that avoids the dependency. The second asks whether work can be parallelized by using an interface contract or mock. The third asks whether a different sequence would move the dependency earlier, and the fourth asks whether the team can absorb the work itself to remove the cross-team coordination.